**Why a self-hosted Managed Agents session can't get a budget**

A single unpriced model is enough to prevent a session on a self-hosted Claude Managed Agents server from receiving a budget. Check for added or mapped model IDs that don't begin with a known model's ID, such as `acme-sonnet`, and price them. In this YAML, input costs $3 and output costs $15 per million tokens, both written as quoted values:

```yaml
pricing:
  models:
    acme-sonnet:
      input: "3"
      output: "15"
```

The map belongs in the settings file under `pricing.models`.